**Can the Activity Feed tell me whether a comment was lost when someone cleared an attestation?**

*A teammate cleared one on the Security posture page in claude.ai, and I expected the log to list what was removed.*

The Activity Feed will confirm only part of that. It does record an activity when an attestation is cleared, so the clear itself shows up. That activity does not indicate whether a comment was deleted along with it.

The absence of any mention is therefore no evidence that a comment survived or never existed. Clearing an attestation deletes its comment, including one that was hidden from the member who cleared it, and the deletion cannot be undone.